Priya inherits a C++ desktop app that embeds Zoom meetings, and an error number in her logs doesn't match the table she is reading. Before trusting any fix, she needs to know which build of the library she has installed.

The partner-built Zoom plugin in Anthropic's `anthropics/knowledge-work-plugins` repository includes a Windows Meeting SDK guide, "Common Issues & Troubleshooting Checklist", written for **SDK v6.7.2.26830**. The guide notes that SDK versions differ in three ways: the callback methods they require, their error codes, and their API behavior. A mismatch could therefore explain what Priya sees.

She can find her installed version in two places. One is the file `SDK/x64/version.txt`. The other is the properties of `sdk.dll`, under the Details tab. She then compares that number with v6.7.2.26830.